`CMA_SERVER__ADDR` is the environment variable for `server.addr`, the listen address of a self-hosted Claude Managed Agents server. The default is `127.0.0.1:8400`. In the server's YAML settings file, the same setting is the `addr` key inside the `server` section:

```yaml
server:
  addr: 0.0.0.0:8400
```

A variable overrides the file, and the file overrides the default. The startup log shows which value won and where it came from, for example `server.addr=0.0.0.0:8400 (file)`.